In Anthropic Sandbox Runtime (srt) on Linux, a `denyRead` of `/` paired with an `allowRead` of `/` denies nothing. The runtime expands the root deny into the children of the root directory, and the allow entry covers every one of those children, so no read is blocked by this combination:

```
denyRead: ["/"], allowRead: ["/"]
```